**Virtual backgrounds in the Zoom Meeting SDK for Web**

Virtual backgrounds in the Zoom Meeting SDK for Web come with specific browser guidance in the browser-support reference of the Zoom plugin for Claude (`anthropics/knowledge-work-plugins`). The reference recommends requiring Chrome, Edge or Firefox, on desktop only. It also says to make sure that SharedArrayBuffer, a browser capability that needs COOP/COEP headers, is enabled. Safari users won't have the feature.